**Q: For a model picker in the TypeScript Agent SDK, which field do I show people and which do I send? Also, one entry just says `haiku`. How do I learn the real model?**

The `ModelInfo` type describes each available model. Show `displayName`, the human-readable name, along with `description`, which describes the model's capabilities. Send `value`, the model identifier to pass in API calls.

For an alias entry, read `resolvedModel`, the model ID that the entry's `value` resolves to. The `haiku` alias entry, for example, has a `resolvedModel` such as `claude-haiku-5-5`. This field is optional, typed `string | undefined`, and requires Claude Code v2.1.197 or later. Because the SDK version tracks its bundled Claude Code version, you need the SDK release with the same patch number or later.